A high-risk AI use case may need a structured AI impact assessment (AIA) that classifies it under regulation and recommends conditions. Teams using the ai-governance-legal plugin from Anthropic's anthropics/claude-for-legal repository get that assessment, with its regulatory classification and recommended conditions, as a draft that a lawyer reviews. The command that generates it is:

```
/ai-governance-legal:aia-generation
```